Before a demo goes public, an Anthropic DevRel engineer rereads its write-up and finds a sentence comparing its results with a model that hasn't been released. The demo itself runs on a public model, so he wonders whether a passing remark matters. For anthropics/claude-code-playground, the DevRel team's GitHub repository of Claude Code setups, skills and demos, it does. The Pre-flight section of its pull request template, a checklist completed when proposing an entry, opens with this item:

```
- [ ] Public models only; nothing unreleased is used or mentioned
```

The rule covers two things: what the entry uses and what it mentions. Running only on public models satisfies the first half, but the stray sentence fails the second. He deletes the comparison, confirms that the code and prompt refer only to public models, and then ticks the box.